Copying a helper from an old internal repo, an intern at a vineyard-management company starts the file with `import httpx`, builds a timeout object and hands it to the Claude API client. The project runs version 1.0 of the `anthropic` Python SDK, and the grape-harvest report never gets generated.

The import line is the cause. From 1.0 onward the SDK is built on `httpx2`, and objects from the `httpx` package (`httpx.Timeout`, `httpx.Client`, transports, limits) are rejected or fail at request time. Code that imports the HTTP library itself should write `import httpx2 as httpx`:

```python
import anthropic
import httpx2 as httpx

client = anthropic.Anthropic(
    timeout=httpx.Timeout(60.0, read=5.0, write=10.0, connect=2.0),
)
```

With the alias, the name `httpx.Timeout` in this file refers to `httpx2.Timeout`, the same class as `anthropic.Timeout`. Because some failures appear only when a request is sent, successfully constructing the client does not prove the import was right.